A follow-up `user.message` does not revive a Claude Managed Agents session that has stopped at its spend cap, and neither does any other event. The session is paused rather than terminated, which leaves the client a choice: raise or otherwise change the session's `budget`, remove it, or consider the session finished and leave the stream loop. The pause is recognizable on the `session.status_idle` event, where `stop_reason.type` is `budget_reached`.